**Reading the cause of a failed Anthropic SDK call from a trace**

A value of `502` on an Anthropic SDK request span means the error response carried no error type, so the SDK recorded the HTTP status code instead. A named type such as `rate_limit_error` is the call's own error type. Failures inside the SDK show up as `client_error`, `client_timeout_error`, or `connection_error`, and a Messages API stream that the server cut short shows up as `api_error`. OpenTelemetry spans from the SDK hold all of these values in `error.type`.